**Q: Can my team get the whole Claude Platform through AWS yet?**

Yes. Anthropic announced in its changelog that Claude Platform on AWS is generally available, and that AWS customers can use the full Claude Platform through AWS. Claude Platform on AWS is the name of the offering: it pairs the complete set of Claude Platform features with AWS authentication and AWS billing. In practice, a customer authenticates with AWS IAM, audits with CloudTrail, and pays on one AWS invoice. The service itself runs on infrastructure that Anthropic manages. It is a separate option from Claude on Amazon Bedrock, which remains available.